Inference hooks is, according to Anthropic, a single enforcement layer that covers every Claude Enterprise surface. Anthropic says an organization does not have to do separate integration work for each product and does not need an agent per product. The feature, released in beta on August 5, 2026, performs inline data loss prevention by checking prompts and tool call responses before they reach Claude.